**Q: I saw a "scheduled digest" under the managed-agents folder of Anthropic's commerce-agents repo. Does it need someone at the merchant portal to start a conversation?**

No, it runs without an operator. The script is `merchant-agent/managed-agents/scheduled-digest/run_morning_digest.py`, and it performs exactly one `MerchantAgent` turn that asks what needs attention today. The turn runs over the retail example's mock merchant, so the unmodified script reports on sample data.

The folder name can mislead. Although the script sits under `managed-agents/`, its turn runs on `merchant_agent_runtime`, which is the repository's Messages API runtime. The `merchant-agent/managed-agents` README describes the folder as a headless digest run on the Messages API runtime, meant for a job scheduler.